# How to Send Structured Data over the Zoom Video SDK Command Channel on Windows

The partner-built Zoom plugin in Anthropic's knowledge-work-plugins repository includes a Windows example for the Zoom Video SDK command channel, which carries custom messages between session participants. For structured data, the example recommends JSON encoding with the `<json/json.h>` library.

**Step 1: Use one envelope.** Every message is a root object with two fields, `"type"` and `"data"`.

**Step 2: Serialize and broadcast.** `SendJsonCommand` fills a `Json::Value`, writes it out with `Json::StreamWriterBuilder`, widens the text, and passes it to `CommandHandler`, the example's wrapper class around the channel.

```cpp
void SendJsonCommand(CommandHandler* handler, const std::string& type,
                     const Json::Value& data) {
    Json::Value root;
    root["type"] = type;
    root["data"] = data;

    Json::StreamWriterBuilder builder;
    std::string jsonStr = Json::writeString(builder, root);
    std::wstring wideStr(jsonStr.begin(), jsonStr.end());

    handler->SendToAll(wideStr);
}
```

**Step 3: Know what the broadcast does.** `SendToAll` calls `m_cmdChannel->sendCommand(nullptr, command.c_str())`. According to the example, the `IZoomVideoSDKCmdChannel` method `sendCommand(user, cmd)` returns a `ZoomVideoSDKErrors` value, delivers to the named user, and reaches all participants when `user` is NULL.

**Step 4: Parse on arrival.** `HandleJsonCommand` reverses the process. It narrows the wide string, parses it from a stream, and branches on the type only if parsing succeeds.

```cpp
void HandleJsonCommand(const std::wstring& cmd) {
    std::string narrowStr(cmd.begin(), cmd.end());

    Json::Value root;
    Json::CharReaderBuilder builder;
    std::istringstream stream(narrowStr);

    if (Json::parseFromStream(builder, stream, &root, nullptr)) {
        std::string type = root["type"].asString();
        Json::Value data = root["data"];

        if (type == "position") {
            int x = data["x"].asInt();
            int y = data["y"].asInt();
            // Handle position update
        }
    }
}
```

The sample `"position"` message type carries two integers, `x` and `y`, inside `"data"`.